**Claude Console refresh times for Linked billing**

The Claude Console updates its Linked billing figures (Claude Platform OAuth, beta) on three schedules:

| Page | Figure | Timing |
| --- | --- | --- |
| Customer's Linked platforms | The app's spend this month, against the cap | Within about a minute |
| Customer's Linked platforms | The app's cost and usage this month | Every few hours |
| Operator's User profiles | **Requests** and **Tokens** | About once an hour |

The operator is the organization that runs the app. On its User profiles page, an individual request can take a few hours to appear.